`agent.thread_context_compacted` is a session event in Claude Managed Agents (beta, Claude API) indicating that context compaction, meaning summarization, occurred during the session. The event is small: apart from `type`, its only fields are `id` and `processed_at`, the date-time at which compaction was processed. The List Events endpoint can return just these events:

```
GET /v1/sessions/{session_id}/events?types[]=agent.thread_context_compacted
```